**Decision guide: is a domain ready to announce its analytics agent?**

These questions follow the practices that Anthropic's data team reported on June 3, 2026 for its Claude-based analytics agent. Offline evals here are question/answer pairs used to check the agent.

**Does the eval set cover both common and uncommon questions?**
Anthropic uses dashboard-based evals for the most common stakeholder questions, auto-generated by Claude and validated by humans afterward. For the remainder of the domain it uses long tail evals, which Claude writes as plausible questions after being fed business context like roadmaps and table docs. Any correction a stakeholder makes to the agent in a thread is also treated as a candidate eval.

**Can the expected answers drift?**
An eval written against live data goes stale as soon as the underlying number moves. The team recommends one of three anchors: pin the eval to a snapshot date, write it against a stable fact table, or have the grader assess the agent's query instead of its number. It also advises wiring the suite into CI, so a PR that touches a dependency re-runs the affected evals.

**Has this domain's slice cleared the gate?**
Anthropic gates launches per domain. A domain owner cannot announce the agent to stakeholders until the owner's slice of the eval set passes a threshold, which the team initially set at ~90%. If the slice falls short, the reference docs get fixed before users encounter the failures.

**Is clearing the gate the final target?**
The team's stated goal is higher: ~100% offline accuracy, with each correct answer also going through the semantic layer (compiled metric and dimension definitions), where one exists. Reaching it means no obvious gaps, provided eval coverage is proper. Wrong answers remain possible.